**Terminal command to check that Claude Code is under our HIPAA setup?**

Restart Claude Code, then run:

```
/status
```

Look at the Organization configuration line, which should list HIPAA. This check is for Claude Code (local mode) in a Claude Enterprise organization.

The result has a limit: it confirms local coverage only. It doesn't tell you whether the unified HIPAA configuration, the organization setting that also includes cloud features such as Claude Code cloud sessions and Remote Control, has been applied. For that, check Organization settings > Data and privacy, and keep protected health information (PHI) out of newly covered features until all applicable checks pass.